The usage ring in the Claude Desktop Code tab shows your plan usage when you click it. It appears in one of two places: under the prompt box, or next to your name at the bottom of the sidebar. The plan usage it reports is shared across all your Claude Code surfaces, so it is not limited to work done in the desktop app.